**My code reads support tickets through the Claude API and needs priority, category and customer name every time. Claude's write-up contains them, but scattered through sentences. Better approach?**

Put those fields in a tool schema. When an application needs a JSON object with specific fields, not prose that happens to include the information, a tool schema enforces the shape. In tool use, you describe an operation and the form its inputs take; when Claude calls it, the response has a `tool_use` block containing the tool name and a JSON object of arguments. Define a tool whose inputs are priority, category and customer name, and your code reads those values straight from the arguments. Structured, guaranteed-shape output is one of the standard reasons to use tools with Claude.